**Which requested models have a third fallback option?**

Two do. On Claude Platform, a refused Claude Opus 5.6 request or a refused Claude Fable 5.2 request can move to `claude-opus-5` or `claude-opus-4-8`, and each model permits one more target from its own family. The extra target for Claude Opus 5.6 is `claude-opus-5-5`. The extra target for Claude Fable 5.2 is `claude-fable-5-1`. These permitted lists apply to `fallbacks` entries and to retries that redeem fallback credit.